`ip-legal`, a plugin in the anthropics/claude-for-legal repository, is described in the opening preamble of its cold-start (first setup) interview as being for people who manage trademarks, copyrights, patents, trade secrets and open source obligations. The work it names is clearance, enforcement, portfolio tracking and IP clauses in agreements. The same preamble asks "Not your area?" and points users outside that field to the command `/legal-builder-hub:related-skills-surfacer`.